Tomás is drafting an architecture review for a pharmacy benefits startup whose Claude API organization is HIPAA-ready. His spreadsheet has one row for sending prompts to Claude, marked "covered," and he has been assuming that every option on those requests inherits the same status under Anthropic's Business Associate Agreement (BAA).

The Messages API is indeed an Eligible Service under the BAA, but its features are covered only by name. There are six: prompt caching, structured outputs, memory, web search, the bash tool and the text editor tool. Their coverage applies under versions of the BAA accepted after 4/1/26. Any Messages API feature missing from that list is not covered. Tomás should give each feature its own row, compare it against those six, and confirm the date on which his organization accepted its BAA.